**Q: My understanding is that when I ask Claude Code to review a PR, the Codacy plugin can bring in coverage and duplication data as well as quality issues. Have I got that right?**

Yes. The Codacy plugin for Claude Code has a skill for this, codacy-code-review, which enriches pull request code reviews with Codacy data. Its marketplace listing names four kinds of data: quality issues, security findings, coverage and duplication. Your list was missing only the security findings. The skill's description says to use it whenever the user asks to review a PR or to check what a pull request introduced, so your review request is one of the cases it is meant for.